For a side-by-side experiment, the developer of a sports-recap generator wants some calls to Claude Sonnet 5.5 handled in the US and others handled wherever capacity exists. He has started sketching a proxy to sort the traffic.

No proxy is needed, because data residency in the Messages API on the Claude API offers two controls. The first works call by call: add `inference_geo` to a `POST /v1/messages` request.

```json
"inference_geo": "us"
```

The value `"us"` confines inference to US-based infrastructure, while `"global"` allows any available geography. The second control is a default for the whole workspace, the `default_inference_geo` setting in the Claude Console.

His experiment mixes geographies, so the per-request parameter fits. A project with one policy for all traffic could use the workspace default instead. US-only inference on Claude 4.6 and later models costs 1.1x the standard rate.